**Decision guide: does "Building your first workflow with Cowork" cover what you need?**

Anthropic's webinar "Building your first workflow with Cowork" has a defined audience and a published list of topics. These questions match common needs against what it teaches.

*Have you never used Cowork?* Brand new users are the intended audience, according to Anthropic. The session begins from an overview of what Cowork is and how to get started, and it also addresses how to get the most value from Cowork as an agentic partner.

*Are the terms connectors, skills and plugins unclear to you?* The part of the webinar named "Cowork basics" takes up all three, and Anthropic says they are "explained simply."

*Are you unsure whether to work in Cowork or in Chat?* That choice also belongs to "Cowork basics," which discusses when to use Cowork versus Chat.

*Do you hesitate when Cowork requests a permission?* The topic titled "Permissions, demystified" handles two matters: what Cowork is actually asking for in a permission request, and what a user should look for before giving approval.

A yes to any of these questions points to material that appears on the webinar's list of what attendees will learn.